**Q: Our first customer is ready to pay for their own Claude usage in our tool. Can they link today while I do the paperwork afterward?**

The order is the other way around. The feature you want is Linked billing, in beta on the Claude API: each customer pays for the Claude usage in your product through their own Claude organization. No customer can link until you've registered your product as an OAuth app in the Claude Console.

You do that setup once for the app, not once per customer. Check your permissions first, because every step of the setup needs the Admin role in your Claude organization. If you don't hold that role, someone who does has to carry out the steps.